For an organization that uses UKG and wants its HR and workforce data available in Claude, access comes through an application, and the people who can apply are UKG customer administrators. The plugin in question is UKG Bryte, listed in the Claude marketplace, and it is currently at the Beta Early Access stage.